A customer-managed key (CMEK), the key you hold in your own key management service for Anthropic to encrypt your data with, has side effects once attached to a Claude Console workspace. Some features are turned off by the key. The attachment can also turn on Access Transparency for that workspace, and you have no way to turn Access Transparency off. Anthropic recommends reviewing which features a key turns off before you attach it.